Members of a climbing gym ask a chat assistant whether the 6 p.m. class has space. Since last week's speed-up, some replies answer without checking the schedule tool at all, and others print something resembling a function call straight into the chat bubble. The assistant runs on Claude Opus 5, and the speed-up was this Messages API setting in Python:

```python
thinking={"type": "disabled"},
```

Both symptoms are known quality risks of turning off thinking. With no reasoning first, Claude Opus 5 can skip a tool call that the task needs, or write a tool call as plain text. The Turn off thinking troubleshooting page has fixes for these output problems, and it also covers errors about `"disabled"` and `"between_tools"`.

For speed alone, lowering effort is the better first step. Turning off thinking suits short, routine tasks and lowers quality on tasks with several steps.